Whether a connector to a plant's maintenance system (a CMMS) can write data is not something to take for granted. For Limble, the public setup guide does not confirm the write scope, according to the breakdown-diagnosis skill that uses Limble as its worked example. For that reason the skill, which belongs to Anthropic's Claude for Manufacturing plugin, was built around read-only access. Write capability counts there as an upgrade and is never presumed to be available.